**Finding the chip in a new passport**

A retired geography teacher has just received a new passport, and his granddaughter has told him that it holds a chip that a phone can read. He turns the booklet over several times and cannot tell where the chip sits. He owns an iPhone and uses Claude.

A plugin made for this question is listed in the Claude marketplace. It is called Superpass, and its one-line summary reads: "Where the chip is in your passport or ID card, and how to read it with your iPhone." That covers both halves of his problem, the location of the chip and the way to read it. ID cards are covered as well as passports, and the phone named is the iPhone.

To get it, he opens the listing at https://claude.com/marketplace/plugins/superpass and chooses "Add to Claude", a link that opens in a new tab.